**I'm choosing "Start fresh" now that my employer's Claude Enterprise org claimed my account. Can I keep a backup and upload it later?**

You can keep a copy, but it's for personal records only and can't be imported into the organization's workspace. There are two ways to get one. Before choosing, sign in to your personal account, open Settings > Privacy, export your data, and download the file. After choosing, pick "Download your data," and Anthropic emails a link once the account closes. Download it right away: it expires after 24 hours and may work only once. Claude for Teachers and FERPA-covered accounts don't get that link.

Neither copy includes the files in your artifacts or the original files you uploaded.